**Q: Agenda for Anthropic's "Cyber at the Frontier, Level 1" workshop?**

The workshop has five parts:

1. **See what changed:** how attackers use AI agents, why the patch window is now hours, and what AI can and can't do for defenders.
2. **Know what you have:** participants build a systems inventory with Claude.
3. **Threat model first:** Claude interviews participants and drafts a short threat model.
4. **Find and fix:** participants walk through the Claude Security plugin in a guided browser simulation.
5. **Plan your first hour:** participants build an incident response plan for the first hour of an incident.

The first part explains the current situation, and the remaining four are practical exercises.